**What was HubSpot struggling with before it brought in Claude?**

Across the organization, too much manual work was competing for too little time, according to the HubSpot case study on Claude. Engineers put significant hours into migrations and maintenance, work that was necessary but did not directly add customer value. Marketing teams had trouble keeping context consistent across campaigns. Customer success managers could not extend personalized guidance beyond their highest-priority accounts. HubSpot's distributed codebase added to the engineering burden: with thousands of services interacting daily, the learning curve slowed teams down when they tackled large-scale migrations or unfamiliar code.